Every Friday, a reminder tells a cruise line's developer to ask for a fresh copy of the credential she used when installing the shore-excursion tools for Claude. She fears the connection will drop without one.

She can delete the reminder. That credential is the setup token of a Claude Enterprise MCP tunnel, and its job is limited to letting the setup component of the tunnel stack add, view, and revoke the tunnel's certificate authorities (CAs). It is meant to be brief, at 1 or 7 days, and an Owner (Owner or Primary Owner) revokes it after setup. An install that is already running doesn't need it.

A new setup token becomes necessary when she replaces the CA, which lasts 5 years. Had the cruise line brought its own certificates, it would never have needed a setup token.